Chats on Claude Team and Enterprise plans are private to each person by default. A colleague sees a conversation only if the person who had it shares it with them. Owners and Admins can't browse conversations in the app either, although the Primary Owner, one person per organization, can run an organization-wide data export of all conversations.